**Entry file, compatibility settings and bindings for a Workers MCP server**

A compatibility date of `2025-03-10` and the single compatibility flag `nodejs_compat` are the values that Anthropic's `build-mcp-server` skill shows for its Cloudflare Workers MCP (Model Context Protocol) template. The `main` entry is `src/index.ts`. The server class `MyMCP` appears twice, once in a migration and once in a Durable Object binding named `MCP_OBJECT`:

```jsonc
"migrations": [{ "new_sqlite_classes": ["MyMCP"], "tag": "v1" }],
"durable_objects": {
  "bindings": [{ "class_name": "MyMCP", "name": "MCP_OBJECT" }]
}
```

All of these settings are kept in `wrangler.jsonc`.